**Usage analytics for plugins in the Claude directory**

Usage analytics become available once a plugin is live in the Claude directory. They show installs by product surface and by version, which lets developers prioritize fixes and features for their users. On the discovery side, developers see how often the listing is viewed and which searches lead people to it, so they can refine the listing to reach new users. Anthropic described these analytics on September 25, 2026.